**`bill_to: "self"` needs the operator service account**

`bill_to: "self"` marks a Claude API request as one that your own organization pays for. In Claude Platform linked billing (beta), it can't be combined with a customer's access token: that pairing returns `400 invalid_request_error` with no error code. Send self-paid requests as your app's operator service account, the service account that operates your OAuth app. If Anthropic has limited your organization to billing customers, you can't pay for requests yourself.